Referees in an amateur soccer league ask a phone app about the season's regulations, and each question carries the full 50KB rulebook as the system prompt. The developer wants to stop paying full price for that text with as little code change as possible.

Automatic prompt caching is the simplest caching option on the Claude API. One top-level argument, `cache_control={"type": "ephemeral"}`, goes on the Python SDK call, and the last cacheable block of the request is cached:

```python
response = client.messages.create(
    model="claude-opus-5-6",
    max_tokens=16000,
    cache_control={"type": "ephemeral"},
    system=rulebook_text,
    messages=[{"role": "user", "content": "Summarize the key points"}]
)
```

The argument sits beside `model` and `system`, so the rulebook stays a plain string. The first request gets no discount. Later requests pay less for the cached portion, at a rate that depends on the model.